Marguerite owns a bakery and uses Claude for everything from naming seasonal pastries to summarizing supplier terms. She wonders whether she must double-check all of it equally, which would eat her evenings, or whether she can simply trust it.

Neither extreme fits. AI is capable, but it has limitations, and Anthropic's AI Fluency guidance recommends adjusting the level of scrutiny to the task. Three questions decide how closely to look: what is being asked, how high the stakes are, and how verifiable the output is. For Marguerite, a list of pastry names carries little risk and needs only a glance. A summary that will drive a year's purchasing matters more, and she can check it against the contract. If she shares the result, an AI diligence statement, a note on AI's role and her own review, can record what she checked.